`BetaManagedAgentsAgentToolUseEvent` and `BetaManagedAgentsAgentMcpToolUseEvent` report an agent's tool calls and MCP tool calls in a Claude Managed Agents (beta) stream. A C# loop replies to them only when the event's evaluated permission is `"ask"`, and the reply is a tool confirmation. For an MCP call, joining the server name and tool name labels it for your approval logic. Below, `Approve` is your own decision function and `Confirm` sends the confirmation.

```csharp
string? permission = e.EvaluatedPermission?.Raw();
switch (e.Value)
{
    case BetaManagedAgentsAgentToolUseEvent call when permission == "ask":
        await Confirm(call.ID, Approve(call.Name, call.Input));
        break;
    case BetaManagedAgentsAgentMcpToolUseEvent call when permission == "ask":
        await Confirm(call.ID, Approve($"{call.McpServerName}/{call.Name}", call.Input));
        break;
}
```